**A test-only rule that suddenly applies everywhere**

After a teammate edited the header of a testing rule, Jonas noticed Claude citing test conventions while writing deployment scripts. The file still listed its patterns, so he assumed the scoping was intact.

The likely culprit is broken YAML. In Claude Code, a rule in `.claude/rules/` is limited to certain files by a `paths` field in its frontmatter, the block between `---` markers at the top. If that YAML doesn't parse, Claude Code doesn't drop the rule. It ignores the frontmatter and loads the rule as though it had no `paths`, and a rule without `paths` in the project's `.claude/rules/` loads at launch.

Jonas can view the parse error by starting in debug mode:

```bash
claude --debug
```

Once he repairs the YAML, say by closing an unmatched quote, the rule goes back to applying only to matching files.